Fifteen to thirty seconds is the usual range to allow a Claude Code hook that is evaluated by an LLM from a prompt instead of running a script. The range is a typical setting, stated as "usually 15-30s for prompt hooks". It appears as a checklist step in "Migrating from Basic to Advanced Hooks", a reference file of the hook-development skill in the plugin-dev toolkit (anthropics/claude-plugins-official), and the value goes in the hook's `timeout` field.